**MeisterTask in the Claude Marketplace**

Among the integrations offered in the Claude marketplace on claude.com is MeisterTask, whose listing sums up its purpose in one line: "Create, search, and update tasks, projects, and notes." Those three verbs and three objects describe what Claude can do with MeisterTask once the integration is in place.

The listing describes MeisterTask as a work management platform. By its own account, the platform is hosted in Germany and built on simplicity, and it gathers a team's projects, tasks, and documentation in a single place. A team that plans its work in MeisterTask therefore keeps its to-do items and its written material side by side.

The piece that links this platform to an AI assistant is the MeisterTask MCP server. It connects a user's MeisterTask workspace to their assistant. Authorization comes first: the assistant can act on the workspace once it has been authorized, and the capabilities that the listing describes all follow the words "Once authorized."

For people who want a starting point, the listing says that MeisterTask offers template skills and pre-built workflows. These are aimed at the most common MeisterTask use cases, and the listing marks out their range with two examples, running from project kickoff to task breakdown.